Two sister museums each have an early connection from claude.ai to a collections catalog, and their IT leads want one shared upgrade plan. A single plan won't fit, because research preview MCP tunnels in Claude Enterprise come in two kinds.

Open each tunnel's page in **Organization settings > Tunnels** and decide by the banner or token, not the badge. The art museum's page shows the banner "This is a beta tunnel". That tunnel can't be upgraded in place, so it gets replaced by a new tunnel, and the new domain gives every connector a new URL.

The science museum's install runs a `3.0.0-alpha` release of the chart. That tunnel is upgraded and keeps its ID, domain, and connectors. The upgrade can cut long calls, though, and the steps come from the Anthropic account team.